**`/grow-pipeline`, `/call-list` and `/marketing-monday`**

`/grow-pipeline` and `/call-list` are commands in the Claude for Small Business plugin that find prospects resembling the business's best customers, write outreach in the owner's voice, and tell the owner who to call today. A third growth command, `/marketing-monday`, reports what's working, what customers are saying, and what competitors changed.

```
/grow-pipeline
/call-list
/marketing-monday
```